**Why there is no OAuth-only switch**

Tomasz maintains a Model Context Protocol (MCP) client and keeps searching the design for a flag meaning "this client supports third-party sign-in." He cannot find one and considers inventing his own.

The authors of MCP proposal SEP-1036 (created 2025-07-22, status Final) considered a capability specific to external, third-party OAuth authorization and rejected it. They chose URL mode elicitation, in which a server asks the client to send the user to a URL in the browser. It is more general and supports multiple use cases, including OAuth flows, credential collection and payments. Under the proposal, Tomasz declares `url` among his client's elicitation modes:

```json
{
  "capabilities": {
    "elicitation": {
      "form": {},
      "url": {}
    }
  }
}
```

Later protocol changes are not reflected in SEP-1036; the current MCP specification is authoritative.